# Decision Guide: Whether and How to Transfer Labels with scANVI

This guide follows the label transfer advice in the scvi-tools skill, part of the bio-research plugin in Anthropic's knowledge-work-plugins repository.

## First decision: is label transfer the right method?

Label transfer, or reference mapping, predicts cell types in unannotated query data with a model already trained on annotated reference data. The skill presents it as quicker than re-clustering and more consistent from one study to another. It recommends the method in these cases:

- You have a new dataset and an existing atlas to annotate it with.
- Several studies need to be annotated consistently.
- Speed matters, and you want to skip re-clustering and manual annotation.
- You want the quality of expert-curated reference annotations.

## Second decision: which workflow?

The skill lists three options. You can train a new scANVI model on the reference and then map the query to it. You can load a pre-trained model, for example from Model Hub. You can also use scArches, which extends an existing model with query data and preserves the reference.

## If you choose a pre-trained model

According to the skill, scvi-tools maintains models on HuggingFace at https://huggingface.co/scvi-tools. The example below downloads a model file and loads it together with the query data, `adata_query`:

```python
from huggingface_hub import hf_hub_download

model_path = hf_hub_download(
    repo_id="scvi-tools/example-model",
    filename="model.pt"
)

model = scvi.model.SCANVI.load(model_path, adata=adata_query)
```

Many published atlases also provide pre-trained models, the skill notes, and these are opened with the same `scvi.model.SCANVI.load` call.